**sentry-autofix: setup by hand**

The sentry-autofix quickstart for Claude Managed Agents can be set up without the guided walkthrough:

```bash
ant auth login
npm install
./agents/setup.sh
$EDITOR .env              # GITHUB_REPO_URL, GITHUB_TOKEN, SENTRY_CLIENT_SECRET
npm run fix -- SHOP-1A
npm run dev
```

Inside `./agents/setup.sh`, `ant apply` creates the agent, environment, and vault, and then `npm run sentry-login` stores the OAuth credential. The last two commands are alternatives. `npm run fix` repairs one issue by its Sentry short ID with no webhook needed, while `npm run dev` listens on `http://localhost:3000/webhooks/sentry` for new issues.